Automatic rate limits through a workspace meant for Claude Code are not something to plan on with Claude Platform on AWS, because that Claude Code workspace isn't currently available there. A screen devoted to Claude Code is missing too, and its usage is shown in the general usage view instead. Reporting tools built for this platform face one more gap, since they can't currently call the Claude Code Analytics API.